A script that hunts for duplicate color values in a language-exchange app's style sheets flagged one near-black hex code. It appears once as a text color and once as a background in the styles for the AI sign-in control, and the developer suspects a copy-and-paste slip.

Both entries are correct. In the design of the Claude button, used for sign-in and Linked billing in the Claude Platform OAuth beta, `#141413` does two jobs. On the light button it colors the words, through `--claude-button-text: #141413` in `.claude-button`. On the dark button it fills the background, through `--claude-button-fill: #141413` in `.claude-button-dark`.

The light button pairs that text with a `#FFFFFF` background, and the dark button pairs that background with `#FAF9F5` text. The colors are fixed, so neither entry should be edited. Claude Platform OAuth is prerelease software and might not be suitable for production use.